**Taking part in MCP security discussions**

People who want to engage with Model Context Protocol (MCP) security proposals and move work along, not just watch, are the contributors that the MCP Security Interest Group seeks, and anyone may join. The group holds a call each month. Between those calls the conversation continues asynchronously on the MCP Contributors Discord, where the next agenda also takes shape. The channel for all of this is `#security-ig`.